Nadia writes an HR assistant whose lookup tool takes an employee ID and a quarter. She has been cramming sample calls into the tool's prose description to show what valid arguments look like, and it has become hard to read.

Tool definitions for the Claude API have a dedicated place for those samples: the `input_examples` field. In the Claude Cookbook tutorial on Programmatic Tool Calling (November 24, 2025, Python, `claude-sonnet-4-6`), it is a list of sample input objects that match the tool's `input_schema`. The `get_expenses` tool, which requires `employee_id` and `quarter`, uses examples such as these:

```python
"input_examples": [
    {"employee_id": "ENG001", "quarter": "Q3"},
    {"employee_id": "SAL002", "quarter": "Q1"},
],
```

The field sits beside `name`, `description` and `input_schema`. The tutorial sends these tools through `client.beta.messages.create` with `betas=["advanced-tool-use-2025-11-20"]`.